Between two meetings, a product lawyer at a software company wants to set up an AI assistant for launch reviews, but she worries that the onboarding questions will take the whole afternoon. She is installing the product-legal plugin from Anthropic's claude-for-legal GitHub repository, and its setup runs through a skill called cold-start-interview, which learns a company's risk calibration by interviewing counsel and reading past reviews.

The skill gives each part a time allotment. Part 2, on the review process, is allotted 3-4 minutes. Part 3, on marketing and claims, is allotted 1-2 minutes. Part 4, on seed documents (counsel's own recent launch reviews), is allotted 3-4 minutes. By the skill's own estimates, those three parts together come to about 7 to 10 minutes. She starts the interview with this command:

```
/product-legal:cold-start-interview
```